**How the CodeRabbit Plugin Examines Code**

CodeRabbit is a plugin in the Claude marketplace that places AI-powered code review, powered by CodeRabbit, inside Claude Code. Its marketplace listing describes the review as external validation, a different perspective on the code. The listing attributes that perspective to two things, a specialized AI architecture and 40+ integrated static analyzers. A static analyzer is a tool that inspects code without running it. The kinds of problem the listing says the plugin catches are bugs, security vulnerabilities, logic errors and edge cases.

The analysis is context-aware, and two techniques supply the context. The first is AST parsing. An AST, or abstract syntax tree, represents a program by its grammatical structure instead of as lines of text. The second is codegraph relationships, meaning the connections among parts of a codebase.

A project's own rules form a further input. The CodeRabbit plugin automatically brings the project's CLAUDE.md file and its coding guidelines into each review, so a developer does not have to add them by hand.

The elements of a CodeRabbit review in Claude Code, as the listing presents them, can be summarized this way:

| Element | Role in the review |
|---|---|
| Specialized AI architecture | External validation |
| 40+ integrated static analyzers | External validation |
| AST parsing | Context-aware analysis |
| Codegraph relationships | Context-aware analysis |
| CLAUDE.md and project coding guidelines | Incorporated automatically |